The ops script at a bike-share company reads organization data without trouble, yet its step for inviting a new colleague to the Claude Console organization doesn't go through. The script authenticates with a key that begins `sk-ant-admin`.

The cause lies in which credential each Admin API operation accepts. In general, Claude Platform's Admin API takes any of three: a Console Admin API key, an access token carrying the `org:admin` scope, or a personal key or service account key scoped to the organization. Some operations are narrower. The endpoints for service accounts, federation issuers, and federation rules accept nothing but an `org:admin` access token. By default, sensitive actions in a Claude Console organization have the same restriction, and inviting a member is one of them.

The fix is to run the invite with an `org:admin` access token, sent in the `authorization: Bearer` header.